**Where a session runs when no scope names an environment**

If nobody has picked an environment for a Slack channel, its workspace or the **Slack** page, and no channel rule (a rule matching channel names) applies, a new Claude Tag session still has one more place to look. That final step is the organization's default environment. To set it, someone with the Owner role opens `claude.ai/admin-settings/claude-code` and makes the choice under **Cloud sessions**.